**Q: Oops, I picked the wrong client on a chat in Claude Desktop on 3P. How do I fix it, and does that work the same way for Code sessions?**

Select the usage tag in the title bar and change it there. The change applies from your next message, or from a later one if Claude is still working. Code sessions are different: their tags can't be changed after the session starts, so check the value first. To tag a chat or session in the first place, open the **+** menu and look under **Tags**. Usage tags are in beta. Tagging chats and sessions requires Claude Desktop 19.28495.1 or later, and your administrator must allow it through the tag's `chatsAndSessions` field.